**Q: How long does Claude Code wait on an ultrareview? I had 30 minutes in my head.**

Thirty minutes was the earlier figure. Claude Code 2.1.260, released September 3, 2026, extended the wait for long-running cloud reviews to up to 45 minutes. The longer wait applied to both ways of starting the review: the `/ultrareview` slash command inside a session and the `claude ultrareview` command run from your shell.

A cloud review that needs, say, 40 minutes falls inside the 45-minute wait of 2.1.260 but would have exceeded the previous 30 minutes. If you seem to be getting the shorter wait, check your installed version with `claude --version`.